Ibrahim, an account manager, remembers discussing a renewal with a client on a Zoom call. When he has Claude search for it, no error appears, but nothing useful comes back either.

The partner-built Zoom plugin in Anthropic's knowledge-work-plugins repository anticipates this in its zoom-mcp runbook. When Zoom MCP search returns no useful meeting content, the runbook gives the likely cause as missing AI Companion features or data that is not indexed. It suggests three remedies:

- Enable Smart Recording and Meeting Summary, two AI Companion features checked in the Zoom web portal under Admin → Account Management → Account Settings → AI Companion.
- Widen the search window.
- Fall back to `recordings_list`, another tool on the Zoom MCP server.

Ibrahim can try a wider window first and turn to `recordings_list` if the search still finds nothing.